The Zoom plugin's Electron Meeting SDK guide on version drift ends its control strategy with regression testing, meaning tests that check whether existing behavior still holds after a change. It advises running callback and error-code regression tests for five areas of a Zoom Meeting SDK integration: join, start, audio, video and share. The guide is part of the partner-built Zoom plugin in the GitHub repository anthropics/knowledge-work-plugins.